An IT team whose help desk software already messages employees about decisions may not want Anthropic to write to them as well. Anthropic's default is to email a Claude Enterprise member when their spend limit increase request gets approved or denied. The team can stop that email on each decision it makes through the Spend Limits API, on approvals and denials alike, by including `suppress_notification: true` in the call.